**No saved local environments to put variables in**

If you want to set environment variables for local Claude Code sessions in Claude Desktop and can't find saved local environments, look at where a new session displays the environment. A position above the prompt box, not under it, means the Code tab is using the earlier layout, which lacks that feature. The tool for the job there is the local environment editor, which takes one `KEY=value` pair per line.